An administrator who intends to keep a role away from batch results on Claude Platform on AWS should expect the batch metadata route to close along with the results route. The two reads are tied together because a single IAM action authorizes both of them. That action is `aws-external-anthropic:GetBatchInference`, and denying it in a policy blocks the pair.